**Q: Which API do I build against to get an executor-plus-advisor setup on Claude Models on Google Cloud (Anthropic managed), and is it generally available yet?**

Build against the Messages API, and treat the feature as beta. On Claude Models on Google Cloud (Anthropic managed), the advisor tool, which lets a faster executor model consult a higher-intelligence advisor model mid-generation, is listed for the Messages API with beta status. You add a tool of type `advisor_20260301` to the request's `tools` and send the beta header `advisor-tool-2026-03-01`.

Claude Managed Agents has no advisor availability listed on that platform. This differs from the Claude API and Claude Platform on AWS, where the advisor is in beta on both the Messages API and Managed Agents.